A beekeeping co-op's hive-log analyst had been given a deliberately chosen level of thoroughness on its previous model. The developer moved it to `claude-opus-5-6` by changing only the model name, then saw in the response that the chosen level was no longer the one stored.

This follows from how Claude Managed Agents treats `effort`, the level (`low`, `medium`, `high`, `xhigh` or `max`) held inside an agent's `model` object. On `POST /v1/agents/{id}`, an omitted `effort` behaves in one of two ways. If the model `id` changes, it resets to the new model's default. If the `id` is the same as before, the stored level stays.

A model switch should therefore state the level:

```json
{"model": {"id": "claude-opus-5-6", "effort": "high"}}
```

The update response echoes `effort` in object form, such as `{"type": "high"}`, which makes the result easy to check.